Whenever Anneke, the IT lead at an architecture firm, swaps a tunnel's credential, she types a line into a shared spreadsheet explaining why. She often forgets, and months later nobody remembers what prompted a change.

The Claude API's Rotate Tunnel Token endpoint, `POST /v1/tunnels/{tunnel_id}/rotate_token`, can carry that note along with the request to replace the connector token. Its one body parameter, `reason`, is optional free text (a string or null, with a maximum length of 1024) that is recorded for audit:

```json
{"reason": "Contractor left the project"}
```

When Anneke has nothing to note, an empty body, `{}`, is valid too. The endpoint is part of the Tunnels API, which is in research preview: it requires the `anthropic-beta: mcp-tunnels-2026-06-22` header and may change without a deprecation period.